**Copy user email addresses** sits at the top of the Organizations page in Claude for Government and is there for tenant administrators who want to email their users. Clicking it opens a page of email addresses, listed for the whole tenant and also for each organization (each workspace in the tenant). Deactivated users are left out of the lists, and everyone else is included.